A developer building a code-review bot tries to spare customers a wasted trip. His plan is to watch for a failure when he creates the authorization request and warn the customer that their account is already tied up. The request succeeds every time, conflict or not.

That is expected in Claude Platform OAuth linked billing, a beta feature on the Claude API. The pushed authorization request succeeds, so `user_profile_already_linked` can't be caught early. The bot needs handling in two later places:

* **The redirect URI:** if the person returns to the app, the redirect carries `error=user_profile_already_linked` with the app's `state` value.
* **The token endpoint:** the code exchange returns the error if the conflicting connection was made after the approval.

A connection here is the record that ties a customer's Claude organization to one of the app's user profiles.